**Choosing which keep-alive setting to raise**

Network congestion and server overload call for different adjustments when a Zoom Real-Time Media Streams (RTMS) bot loses its connection with the message "Keep-alive timeout". The partner-built Zoom plugin's RTMS Bot guide, part of Anthropic's knowledge-work-plugins repository, matches cause to remedy. An overloaded server is addressed with a larger interval, set through `keepalive_interval_ms`. A congested network is addressed with a larger timeout, set through `keepalive_timeout_ms`. Both values go up rather than down in the guide's advice.